Historians and cloud systems frequently keep their timestamps in UTC, so a plant's local zone is only a likely answer for a given data source. A system's default setting is no proof either: it shows the zone in which the account was created, and the data may have been recorded elsewhere. For these reasons Claude is instructed to suggest the local zone without assuming it and never to infer a zone from defaults, under the time interview in the Claude for Manufacturing `onboarding` skill.